An estimator wants job quotes to reflect how long his own machines take, and he asks what numbers he has to gather before setup.

The Claude for Manufacturing plugin collects them in Step 7 of its `onboarding` skill, as the machining data from which the `quote-build` skill derives hours. The list has four parts:

- machine classes, with their work centers, cell, setup hours and tool-change time
- cutting data per material and tool class (SFM and chip load), or the name of the plant's Fusion tool library
- the variance-flag threshold
- the stale interval for cost history

He may not need to recite much of it. If he handed over a routing or asset export in Step 2 (the bulk document drop) or Step 3 (the export folder and dropped files), that export answers most of these questions, and each becomes "confirm or correct."